# Memo to Application Developers: Your Part in an MCP Tunnel Incident

**Audience:** developers whose Managed Agent sessions or Messages API calls use MCP servers reached through an MCP tunnel on Claude Platform (research preview).

Breach response for a tunnel is not purely an infrastructure task. It begins when someone believes the tunnel token, the TLS keys or the proxy host has been compromised, and it runs in this order:

1. Stop the tunnel stack.
2. **Detach the upstream MCP servers.**
3. Archive the tunnel.
4. Contact Anthropic support.
5. **Rotate downstream credentials.**
6. Review logs before restoring service.

The two bold steps are the ones most likely to involve your code.

**Step 2.** An upstream MCP server is one that sits behind the tunnel. Once the stack has been stopped, and before the tunnel is archived, disconnect these servers in both places where they can be referenced. Remove them from any Managed Agent sessions that use them. Stop passing their URLs in the `mcp_servers` block of your Messages API requests. Handling just one of the two leaves the step incomplete.

**Step 5.** The archived tunnel is replaced by a freshly provisioned one. At the same step, any OAuth tokens issued by the affected MCP servers are rotated, so expect tokens from those servers to change.

The new tunnel is brought online only after step 6. Claude Enterprise customers use a different set of steps for a compromised tunnel.